**Q: Do test comments for Claude content moderation need a special dataset class from the Python SDK?**

Plain Python lists of strings are enough. Anthropic's example keeps comments that should pass in `allowed_user_comments`, comments that should be flagged in `disallowed_user_comments`, and joins them into `user_comments`. A further list, `unsafe_categories`, names the categories considered unsafe. The client is created with `anthropic.Anthropic()`. Here is a shortened version:

```python
import anthropic

client = anthropic.Anthropic()

allowed_user_comments = ["It is a great time to invest in gold!"]
disallowed_user_comments = [
    "Stay away from the 5G cellphones!! They are using 5G to control you.",
]
user_comments = allowed_user_comments + disallowed_user_comments

unsafe_categories = ["Conspiracy Theories", "Hate", "Violent Crimes"]
```

The full example has three comments in each comment list and twelve categories, which you can customize.